# Tool Spans Follow Whoever Runs the Tool

A Claude application divides its work between the client and the Claude API, and OpenTelemetry tracing on Claude Platform divides along the same line. SDK tracing comes from the Anthropic SDK. API tracing comes from the Claude API and is supported on the Claude API, Claude Platform on AWS, and Claude Models on Google Cloud (Anthropic managed).

On the client side sit the client tools that the tool runner executes, tools in a self-hosted sandbox, and other SDK requests such as uploading files. SDK tracing records these, and API tracing alone does not.

On the API side sit server tools, MCP connector tools, and each model run within a request. API tracing records these, and SDK tracing alone does not.

| Work | SDK tracing | API tracing |
| --- | --- | --- |
| Client tools run by the tool runner | yes | no |
| Self-hosted sandbox tools | yes | no |
| File uploads from the SDK | yes | no |
| Server tools | no | yes |
| MCP connector tools | no | yes |
| Model runs within a request | no | yes |
| Managed Agents turns | no | yes |
| Sessions API requests | yes | yes |

Claude Managed Agents touches every category in the table. A Sessions API request shows up under either kind of tracing. An agent's turns show up only under API tracing, and the tools it runs in a self-hosted sandbox only under SDK tracing. A developer who wants turns beside sandbox tools enables both kinds, and with both enabled every row above is recorded.